An access-request form at a smart-thermostat maker has a single "role" dropdown, and the developer wiring it to Claude Platform can't decide where its value should go. One request asks for control of the firmware-notes workspace only.

The form needs two fields, because the Admin API treats organization roles and workspace roles as different things. In the Python SDK, `client.organization.users.update` sets `role`, an organization-level value such as `developer`. Calls under `client.organization.workspaces.members` set `workspace_role`, such as `workspace_developer` or `workspace_admin`, which governs access to one specific workspace.

```python
import anthropic

client = anthropic.Anthropic()
user = "user_01WxYzAbCdEfGhJkMnPqRsTu"

client.organization.users.update(user, role="developer")

client.organization.workspaces.members.update(
    user,
    workspace_id="wrkspc_01JwQvzr7rXLA5AGx3HKfFUJ",
    workspace_role="workspace_admin",
)
```

The firmware-notes request maps to the second call. In a Claude Console organization, both changes are sent with an access token in `ANTHROPIC_AUTH_TOKEN` while `ANTHROPIC_API_KEY` is unset.